Comparing sign-ins from two clients, an engineer at a parking garage operator notices that one client's agent tokens name an account and a permission while the other's contain neither.

The difference comes from each client's setup. In Claude Managed Agents workload authorization grants (beta, available by request), which are short-lived JWTs identifying an agent, two claims depend on the customer's credential:

- `scope` is the scope configured on that credential, if there is one.
- `aud_tenant` is the operator's own identifier for the customer's account, such as `acme-prod`. It appears only if the credential includes one.

The operator tells each customer which scopes to request and, where customers can have several accounts, which identifier to set. A server that uses `aud_tenant` rejects grants lacking it and checks that the account belongs to the customer that `iss` identifies.